**A team add-on that doesn't show up**

Kwame's team relies on a packaged add-on for Claude Code, and he went looking for it after starting a session in his Ubuntu installation from Claude Code Desktop on Windows. He can't find it, and he has begun checking whether he set something up wrong.

The add-on is a plugin, and plugins are not available in WSL sessions. A WSL session is a session in the Code tab of Claude Code Desktop that runs inside a WSL 2 distribution in place of Windows, and the missing plugin is a limit of that session type.

Kwame can plan the task without the plugin. The WSL session still suits a repository stored in the distribution's filesystem, and parallel sessions, side chats, visual diff review, branch and pull request status, and worktrees all continue to work in it.